Beauty Salon CRM by MakeBox is a plugin listed in the Claude marketplace. It is aimed at hair, nail, lash and barber salons that run their CRM, the system holding their client records, from the chat. With it, a salon can look at the day broken down by stylist, find free times, book visits and move them, follow up on visits that clients missed, write to clients who are due for their next appointment, ask for honest reviews and plan posts.